# Timeline of a /math-proof:siege run at default settings

The math-proof plugin's siege skill for Claude Code runs a judge and independent workers in rounds. The judge writes queries (self-contained questions, each sent to a fresh worker) and keeps a ledger of claims marked PROVED, REFUTED or OPEN. The stages below assume no setting has been overridden.

**Rounds 1 to 3.** These come before the escalation round, so WAVE sets the ceiling: no more than 4 queries in a round. They also come before MIN_ROUNDS, which defaults to 4, so the judge cannot simply decide to finish. Concluding this early requires an audited chain in the ledger, and the bookkeeping script, ledger.py, decides whether that condition holds.

**Round 4.** ESC_ROUND defaults to 4. If the loop is still running at this point, three things change from here on: the wave cap rises, every worker is a `math-proof-worker-deep`, and the plan brief carries its escalation clauses. Since MIN_ROUNDS is also 4, the judge may now conclude freely.

**Rounds 4 to 14.** WAVE_DEEP governs the size of each round, allowing up to 10 queries. The loop runs for at most MAX_ROUNDS rounds, which is 14.

**After the rounds.** The run enters the proof tail, in which proof.md is written, checked and finalized. A run whose final goal was certified during the rounds gets the SHORT tail. REFINE_STEPS (2) and MAX_COMMIT (9) are the settings that apply to the FULL tail.